**Finding unexpected failures inside Claude Code in telemetry**

An administrator who wants to see how often Claude Code hits unexpected errors in its own code can group OpenTelemetry events by error class (for example `"SyntaxError"`) and by Node.js errno code (for example `"ENOENT"`, when the error has one). Those values arrive in `error_name` and `error_code` on the `claude_code.internal_error` event. That is all the detail about the error itself: messages and stack traces are always left out, so a backend query for them finds nothing. No such events come from Amazon Bedrock, Google Cloud's Agent Platform or Microsoft Foundry sessions, or when `DISABLE_ERROR_REPORTING` is set.